**Does passing `"agent_abc123"` to a new session give me the agent exactly as I first created it? That's been my assumption with Claude Managed Agents.**

That holds only until the agent is changed. In `POST /v1/sessions`, the `agent` field has two forms, and the plain string is shorthand for the latest version, not the original one. The object form names the version explicitly. Both appear here as TypeScript fragments:

```typescript
// String shorthand: resolves to the latest version
agent: "agent_abc123"

// Object form: names the version
agent: { type: "agent", id, version }
```

If you want the configuration as first created, store `agent.version` from the `POST /v1/agents` response and pass it in the object form. Either way, the session pins its version at creation time. Managed Agents is in beta.